**The workspace JSON from the Claude API has several ID-looking strings. How do I tell them apart?**

Field names and prefixes distinguish them. In Anthropic's sample response for Get Workspace (`GET /v1/organizations/workspaces/{workspace_id}`), the Workspace's own `id` starts with `wrkspc_`, `external_key_id` starts with `ekey_`, and `user_profile_id` starts with `uprof_`. The `compartment_id` value has no such prefix and is a UUID-style string. The `type` field is not an ID at all; it reads `"workspace"`. Here are those fields, excerpted from the sample:

```json
{
  "id": "wrkspc_01AbCdEfGhJkLmNpQrStUvWx",
  "compartment_id": "f8a7b6c5-4d3e-4f1a-8b9c-0d1e2f3a4b5c",
  "external_key_id": "ekey_01SDCCSbTxrXDpWc1phhtcfK",
  "type": "workspace",
  "user_profile_id": "uprof_01SDCCSbTxrXDpWc1phhtcfK"
}
```

The `id` value is the one that belongs in the `workspace_id` path parameter.